**Review of a Claude Tag task: pull request work in Slack**

A teammate proposed this message to Claude Tag, the Claude agent that people tag in Slack:

```text
@Claude babysit this PR until it merges.
```

**Comment 1: the end condition is incomplete.** This wording can produce a merge the moment approvals arrive, while review comments are still open. If the real condition is approvals present, comments resolved and your final go-ahead, write all three into the task.

**Comment 2: nothing says which decisions are Claude's.** Left without guidance, Claude judges each case itself. It may make a change that you wanted to see first, or it may check in so often that most of the task is spent waiting for you.

A revised version:

```text
@Claude babysit this PR. Done means approvals are present, review comments are resolved, and I've given my final go-ahead. Handle test failures and lint yourself. Come back to me before merging, and for anything you're not sure is in scope.
```

**Comment 3: the wording is not a lock.** Instructions like these steer Claude without restricting it from deciding on its own. Because the merge must come back to you, add an enforced control such as branch protection.

**Comment 4: this version ends with you.** On other tasks, where Claude closes the thread itself, ask it to attach proof such as the test output or the diff. You can then confirm the work without retracing each step.

**Comment 5: loosen this later.** After you have seen and verified Claude's output over several tasks, you can let it make more decisions without checking in.